# Questions about the scanning controls in Claude Enterprise

These answers cover skill and plugin security scanning, the Claude Enterprise feature that checks new versions of skills and plugins for signs of misuse.

**Where do I set scanning for one custom role?**
Open the role from **Organization settings > Roles** at claude.ai/admin-settings/roles. Its **Capabilities** tab has **Skill and plugin security scanning**, which you turn on or off. The capability determines whether members' own uploads and edits are scanned.

**Where do I let a blocked version through?**
Start in **Organization settings**, on either the **Plugins** page or the **Inventory** tab of **Plugins & skills**, and select the row for the skill or plugin. Choose **Allow anyway…** in its banner, then confirm with **Allow anyway** when the **Allow this version anyway?** dialog opens. You need to be an Owner or Primary Owner, or have a custom role with **Libraries** set to **Can manage**. The allow applies to everyone with access, so read the files and proceed only if you trust their origin.

**Why does my banner use different wording?**
An update that's waiting to replace an earlier version shows **Allow this update anyway…** instead.

**Can every result be allowed?**
No. When a result can't be overridden, the banner states **This kind of scan result can't be allowed.**

**What if the scan never finished?**
The skill is marked **Not reviewed** and isn't usable. Where the banner includes a **Retry** button, selecting it scans the skill or plugin again.